BaseData is the biological dataset on which Basecamp Research trains EDEN, its biological foundation model. Basecamp Research makes two statements about where the data comes from. First, every BaseData sequence is collected under informed-consent and benefit-sharing agreements. Second, each sequence is traceable to country-specific collection permits. Both statements appear in the Claude marketplace listing for the EDEN by Basecamp Research connector.